Escalation-flagger, in Anthropic's commercial-legal plugin (anthropics/claude-for-legal), checks `## Matter workspaces` in the practice-level CLAUDE.md. If `Enabled` is `✗`, the default for in-house users, the skill works from practice-level context and the matter machinery stays invisible. If workspaces are enabled but no matter is active, it has Claude ask: "Which matter is this for? Run `/commercial-legal:matter-workspace switch <slug>` or say `practice-level`."